**Worked example: reading INC-2008 as a triage sequence**

Anthropic's On-Call Kit (the GitHub repository anthropics/oncall-kit) ships a set of sample incident threads in `test-fixtures/corpus/threads/`. One of them, `INC-2008.md`, is marked in its title as "FICTIONAL — test fixture". The engineer, the date and the result in it are invented, and none of it describes a real outage. The thread still shows a clear order of work for a CI (continuous integration) failure alert.

1. **The alert.** A bot reports that `ci-failure-rate` is firing and points to #ci-alerts. A fictional responder picks it up.
2. **Scoping.** The responder compares the failure rate by pipeline over six hours against the day before, using this query:

```
sum(ci.test.failures) by (pipeline)
```

3. **Timeline check.** Next come the releases feed and any merges to `ci/` paths in the last two hours.
4. **Reading a log.** The responder pulls one complete failure log from the log store and reads all of it, "not just the summary."
5. **Root cause.** In the made-up story, a shared fixture dependency had been bumped, which produced failures across repos.
6. **Fix.** The dependency is pinned.
7. **Resolution.** The incident is closed only once metrics are back to baseline, which in the fixture happens at the +37 minute mark.

Each step narrows the question before the next one. The scope comes before the timeline, the timeline before the full log, and the log before any cause is named. The resolution waits for the metrics to recover rather than following immediately on the fix.